An engineering lead named Yuki reviews the AI-built internal tools her team submits. Reviews drift into personal taste about colors and fonts, and she wants a short, shared list to judge interfaces by.

Claude Academy's lesson "Discernment for user experience", part of the "AI Fluency for Builders" course, evaluates an AI-built interface against four criteria in its clinic app exercise:

- **Clarity & Mental Model:** language and patterns the intended user would recognize.
- **Information Hierarchy:** the most important information is seen first.
- **Accessibility:** color contrast, screen reader and keyboard navigation checks pass.
- **Feedback & Error Handling:** user actions are acknowledged, and the interface explains what to do when something goes wrong.

Yuki can put these four headings on her review template and ask reviewers to comment under each.